**Q: Is there a way to manage Claude Desktop on 3P without writing MDM profiles or running a server? If so, who hosts it?**

Yes. Use the Enterprise Admin Console for Desktop 3P, found under **Organization settings** on claude.ai. It lets an organization manage Claude Desktop on third-party (3P) mode, where inference runs through a provider you configure, rather than authoring the configuration in MDM (mobile device management) or hosting its own bootstrap server.

Anthropic hosts the console, so using it brings a legal consequence: your use of the Enterprise Admin Console for Desktop 3P is subject to Anthropic's Commercial Terms of Service at anthropic.com/legal/commercial-terms.